Service account signing key rotation in a Kubernetes cluster creates a task for anyone using `inline` JWKS keys, the keys pasted into a federation issuer for Claude API Workload Identity Federation (WIF). Updating the issuer is your responsibility. Rotation is rare and typically happens only during cluster upgrades. Once it has happened, though, token exchanges fail with a signature error until the new JWKS is pushed.